**Can I locate a citation by searching the answer for `cited_text`?**

*My plan was a string match to decide where footnote markers go. It keeps failing with search results on the Messages API.*

The two strings needn't match. Claude's answer may rephrase a `search_result` or use only part of it, whereas `cited_text` reproduces the cited blocks whole, because a citation can't target a substring inside a text block. For example, a block may read "To get started: 1) Sign up for an account, 2) Generate an API key from the dashboard…" while the answer says "sign up for an account, generate an API key from the dashboard…".

No matching is needed. The `citations` array is attached to the response text block it supports, so put the marker after that block.